# Briefing: Claude.ai's draft notice on SSE and Streamable HTTP

The GitHub repository anthropics/claude-ai-mcp is the communication hub for MCP (Model Context Protocol) integration in Claude.ai. It contains a draft announcement, stored at `drafts/announcement-sse-deprecation.md` and titled "Streamable HTTP recommended for new MCP servers". The announcement concerns two transports that the integration supports for MCP servers: SSE, short for Server-Sent Events, and Streamable HTTP.

**Standing of the document.** Its type is given as Deprecation, and its status line reads "Draft - needs comms review". The statements below are therefore those of a draft that is marked as still awaiting review.

**The recommendation.** All new MCP servers are advised to use Streamable HTTP transport in place of SSE.

**The direction behind it.** The draft states that Claude.ai's MCP integration "is optimizing for Streamable HTTP as the primary transport."

**The outlook for SSE.** Despite the Deprecation label, the draft does not describe SSE servers being switched off. It says that they will continue to work with Claude.ai, with the warning that they may experience reduced functionality over time. Two effects are named:

- Reduced session persistence
- More frequent re-initialization

Both effects are worded as possibilities ("may experience"), and the draft attaches no date to either of them.